Marcus maintains an open-source library and wants a pull request opened for the bug fix he just finished. He types `/ship` in Claude Code and gets `Nothing started. A custom /ship isn't loaded`. He had forgotten that a collaborator once added a homemade command with that name.

The custom command shares a reserved name with Claude Code's built-in `/ship`, which opens a pull request or merge request, and the custom one isn't loaded. What Marcus does next depends on which command he wants. To run the built-in `/ship`, he types the same line again. To run the collaborator's command, he renames it and restarts Claude Code.

The same message can appear for `/steward`, the built-in command that has Claude follow up on an already open pull request, and the two options are identical there.